A reader who wants the outcome of a `/claude-api hillclimb` run, which tunes a Claude-powered app against an eval, can find a final status table followed by a four-part executive summary. The summary's headings, in order, are Recommended change, Versus baseline, Why trust this, and What else was tried. Both the table and the summary live in `narrative.md`, which gets its last rewrite when the loop ends.